**Q: How do I tell the session meter from the weekly ones in the plan usage data from the TypeScript Agent SDK? Matching on the label text feels fragile.**

A: Your instinct is right: classify on `kind`, never on a label. Every row of `rate_limits.limits` in `SDKUsageReport` (the structured `/usage` report, experimental, exported from Agent SDK v0.3.273) has a `kind`, the server's meter kind, with values such as `session`, `weekly_all` or `weekly_scoped`.

```typescript
import type { SDKUsageReport } from "@anthropic-ai/claude-agent-sdk";

function sessionMeter(report: SDKUsageReport) {
  return report.rate_limits?.limits?.find((row) => row.kind === "session");
}
```

For layout, use the separate `group` field, the server's row group, such as `session` or `weekly`. Rows render grouped under it, in the order the server sent them.